A CI job can pass even though the Server Card it was meant to test doesn't exist or its URL has a typo. The MCP Inspector CLI reads the statuses `400`, `404`, `405`, `406` and `410` as "no card offered", skips what remains, and counts no skip as a failure, which leaves the exit code at `0`. Catching this case requires inspecting the printed report as well as the exit code of `--method server-card/check`, the hosting check for these JSON descriptions of remote MCP servers.